A terminal program might print a label when Claude starts a piece of text, write the words as they come, and add a newline when that piece is done. The Claude Messages API stream signals each of these stages for every content block, whether text or `tool_use`. The beginning is `content_block_start`, every token or chunk is a `content_block_delta`, and the finish is `content_block_stop`. With the TypeScript SDK:

```typescript
for await (const event of stream) { // stream from client.messages.stream({...})
  switch (event.type) {
    case "content_block_start":
      if (event.content_block.type === "text") console.log("[Response:]");
      break;
    case "content_block_delta":
      if (event.delta.type === "text_delta") process.stdout.write(event.delta.text);
      break;
    case "content_block_stop":
      console.log();
      break;
  }
}
```